**Q: I've just been asked to roll out Linear, Notion and Sentry to our Claude Desktop users. Do I need to create an OAuth app at each of them?**

No. All three use dynamic client registration, where Claude Desktop registers itself as an OAuth client, so you register nothing at the provider. In the Enterprise Admin Console, open the **Connectors** page under **Desktop 3P** and add each one as a managed MCP server with **Add → Blank**. Pick the **Streamable HTTP** transport, set **OAuth** to **Auto-register (dynamic client registration)**, and enter the URL:

| Server | URL |
| - | - |
| Linear | `https://mcp.linear.app/mcp` |
| Notion | `https://mcp.notion.com/mcp` |
| Sentry | `https://mcp.sentry.dev/mcp` |

There is no client ID or secret to copy for any of the three.